**What carries over when I `copy()` a profile-based Python client with a new key?**

*The base client authenticates from a profile that brings its own headers. I want a copy that uses a plain API key.*

In the Python `anthropic` SDK v2 (Claude API version `2026-10-21`), a credential handed to `copy()` or `with_options()` replaces the existing one, even when the two are different kinds:

```python
keyed = client.copy(api_key=key)
```

Settings tied to the old credential leave with it. A base URL and headers that came from its config or profile are dropped, and those of the new credential are used instead. A base URL that you passed yourself is the exception and stays on the copy. Pass just one credential per call, since two raise `ValueError`.